The request requirements for Claude Opus 5.6 (`claude-opus-5-6`) are nine rules that every Messages API request has to satisfy. They govern data retention, the `thinking` setting, conversation history, `tool_choice`, sampling parameters, prefill, the computer use toolset, the advisor model (beta) and the `fallbacks` list (beta). The starting model makes no difference to whether they apply: code coming from Claude Opus 5.5 is bound by them just as code coming from Claude Opus 4.1 or Claude Sonnet 5 is. Breaking any one of the rules can produce a 400 error.